To tell whether an environment managed by the Anthropic Terraform provider has been archived, check `archived_at` on the `anthropic_beta_environment` resource: null means it has not, and otherwise the value is an RFC 3339 timestamp of the archiving. Creation time and last update time use the same format, in `created_at` and `updated_at`. The environment's identifier, which looks like 'env_...', is in `id`. None of these four attributes can be set, since the schema lists them as read-only.